Knowing which parts of a workflow a model can be trusted with, and which parts still call for closer human involvement, is one thing a firm's own evals can reveal. Another is how to improve what surrounds the model: its instructions, tools, and harness. Anthropic's article "How to evaluate new models" reports that hedge fund Walleye Capital uses its evals for both.